Where should a protocol explain why 20 mg was chosen, and where should it say who may enroll? A pharmacologist at a small biotech had both questions while drafting from FDA-Clinical-Protocol-Template.md, the template in the clinical-trial-protocol skill of Anthropic's anthropics/healthcare repository.

The reasoning for the dose goes in Section 4, Study Design, which has four subsections: 4.1 Overall Design, 4.2 Scientific Rationale for Study Design, 4.3 Justification for Dose, and 4.4 End of Study Definition.

Enrollment rules go in Section 5, Study Population, which has five: 5.1 Inclusion Criteria, 5.2 Exclusion Criteria, 5.3 Lifestyle Considerations, 5.4 Screen Failures, and 5.5 Strategies for Recruitment and Retention. The pharmacologist writes the 20 mg argument under 4.3, puts eligibility under 5.1 and 5.2, and describes plans for finding and keeping participants under 5.5.